**Q: I heard Anthropic was running some kind of live recap of its recent Claude launches in November 2026. When was it set for, and what was it supposed to be?**

That event is Anthropic's webinar "Claude Rearview Roadmap Review: November 2026." It was scheduled for November 19, 2026, from 1:00 to 2:00 PM PT, a one-hour slot. Anthropic billed it as a live look back, led by the Anthropic product team, at what had shipped for Claude. The description promised more than a list of launches: it was meant to cover what each change means for an organization's admins and for its users. The featured speaker named for the event was Steph Soderborg, who works in Product Strategy & Operations at Anthropic.